**Huge local session, `order=desc`, Compliance API returns 400. Three retries, same result. Fix?**

Stop retrying, because it does not help. On very large sessions, some pages from the Claude Compliance API's local session messages endpoint are too large to read and return a 400, and this happens far more often with `order=desc` (newest first).

Read the session oldest first, starting over from its first page. Omit both `order` and `page`:

```
GET /v1/compliance/apps/sessions/local/{local_session_id}/messages
```

Then pass each response's `next_page` value as `page` on the following request. In rare cases an oldest-first page returns this same 400. If that happens, contact Anthropic support and quote the `request-id` response header.